Blocking or prompting for an MCP server named `reports` in Claude Code can catch a second server by accident when its name is `reports__v2`. A deny or ask rule written as `mcp__reports` reaches all of the `reports__v2` tools too, and so does one written as `mcp__reports__v2`. There are two ways to keep the restriction on `reports` only: give one server a different name, or list the tools individually with rules shaped like `mcp__reports__<tool>`.